A nightly chargeback job at a pharmacy chain crashed on an empty price, and its plugin table gained a row that matches nothing the team built. The job bills departments for in-house skills and plugins using the Claude Enterprise Analytics API.

Both symptoms fit the session change of November 20, 2026 for Chat and Cowork unified. For chats that the change reached, the API did not get the names of some skills and plugins that Anthropic did not make.

- In Get Plugin Usage, such plugins could appear under the `plugin_name` value `third-party`.
- In Get Skill Usage, spend for such skills could leave out those chats. `estimated_overage_spend` could be lower, and `attributed_list_price` could be lower or `null`.

The job should accept `null`, keep `third-party` as its own row, and treat the skill spend as possibly incomplete.